**List Workspaces and Create Workspace**

List Workspaces and Create Workspace are Claude API endpoints in the Organization group that live at one path, `/v1/organizations/workspaces`. List Workspaces uses `GET` and lists the organization's workspaces. Create Workspace uses `POST` and creates a workspace. Neither path contains a workspace ID, unlike the endpoints that act on one existing workspace.

```
GET  /v1/organizations/workspaces
POST /v1/organizations/workspaces
```